What should be written to disk after each test of a home-renovation estimating agent? Its developer currently stores the final reply from the Claude API and a pass/fail mark, and she is designing something more complete.

The record to keep is a full trajectory, saved per (case, rep), meaning once for every repeated trial of every case. It contains every message, every tool call and its result, and every error. It also contains the grader's own inputs and outputs, the grader being the function that turns an output into a score.

These saved trajectories are what the eval report draws on. In the full viewer, the Transcripts tab renders them. In the lite report, the per-case rows link to them. For her agent, one trajectory would show each pricing lookup, what it returned, and what the grader was given.